**Q: My colleague worries that if I link Claude to our Qonto business account, it gets broader permissions than I have myself. Is she right?**

Not according to the Qonto listing in the Claude marketplace. The listing describes Qonto MCP, the integration that brings a Qonto business account into Claude, and states: "Every action runs with the same access you already have in the Qonto app." The sentence covers every action, so it applies when Claude browses transactions or statements, issues a client invoice or credit note, manages a debit, virtual, or flash card, or handles a team expense request. By the listing's account, the level of access Claude works with through Qonto MCP is your own level of access in the Qonto app.